# Anatomy of a Glean search response, from the outside in

A response from Glean's `POST /rest/api/v1/search`, as documented for the enterprise-search skill in anthropics/claude-tag-plugins, nests three layers: the response, the SearchResult and the Document.

## Layer 1: the response

The outer object describes the search as a whole. `results` is an array of SearchResult objects with the best match first. `cursor` and `hasMoreResults` deal with paging. `trackingToken` at this level belongs to the search, `requestID` serves to correlate server logs, and `backendTimeMillis` is the server's processing time. Facet bucket counts appear in `facetResults` on real Glean and are optional elsewhere.

## Layer 2: the SearchResult

Each hit has its own `trackingToken`, which is kept for submitting feedback later. It also has a `title` and a `url`, a permalink to the document in the system where it lives. Its `snippets` are previews centered on the match, each shaped `{"text": "...", "snippet": "..."}`. Of those two fields `text` is preferred, since `snippet` is deprecated and may carry highlight markers. The `document` field leads to the innermost layer.

## Layer 3: the Document

| Field | Meaning |
|---|---|
| `id` | Index-wide document ID, which `/getdocuments` takes |
| `datasource` | Name of the app the document comes from |
| `docType` | A type specific to that datasource |
| `title`, `url` | The document's title and URL |
| `metadata` | Includes `datasource`, `documentId`, `createTime`, `updateTime` and `author` |

Two values from a hit feed later calls. The per-result `trackingToken` goes to `/rest/api/v1/feedback`, and the Document's `id` goes to `/rest/api/v1/getdocuments`.